To save time after a dropped connection, a wind-farm maintenance scheduler remembers how far it had read in its agent's activity and continues from that point. Once in a while, a request to book a turbine inspection never reaches the scheduler's code.

The shortcut is unsafe in a Claude Managed Agents session that uses async tools (beta, header `managed-agents-2026-04-01`). An event can become readable later than an event that follows it. If the scheduler saw the later event first and marked its place there, the earlier one appears behind the mark and is missed. The fix is to drop the saved position for reconnects. List the session's threads, read every thread's events from the start, and look through that full history for calls that still wait on the client.